**Q: After calling `reloadPlugins()` in the TypeScript Agent SDK, how can I see what the session has now, and whether anything failed to load?**

The return value, an `SDKControlReloadPluginsResponse`, describes the session after the call. `commands`, `agents` and `mcpServers` give the session's commands, subagents and MCP server status, in the same shapes that `supportedCommands()`, `supportedAgents()` and `mcpServerStatus()` return. `plugins` lists the loaded plugins, and `error_count` is the number of errors from loading plugins.

```typescript
// q is the Query object that query() returned
const result = await q.reloadPlugins();
console.log(result.error_count);
console.log(result.commands, result.agents, result.mcpServers);
```